With approval in hand for 90 cases at three repetitions, the developer of an airline's Claude-powered lost-baggage assistant decides that five repetitions would be more convincing. It is a one-character change in his script.

It also voids the estimate. Under the Claude API skill's eval-building workflow, the cost of a full eval run is `N cases × R reps × $C`, with $C the per-case cost, and the approved case count and rep count are the ones that get run. Changing either one means presenting a new estimate. Here 270 runs become 450, so he recalculates the total and asks again.

One step remains after the full run completes. The projected cost is sitting in a ticket and a planning page, and he replaces it with the measured cost in both, and anywhere else he wrote it down.